Visitors at a planetarium type questions about the night sky into a console, and the staff want Claude's answer to appear as it is written. The Go developer can see many events arriving and is unsure which ones contain words worth showing.

With streaming in the Claude API Go SDK, the printable text is in `anthropic.ContentBlockDeltaEvent` events whose delta (the incremental piece of content) is an `anthropic.TextDelta`. The program calls `fmt.Print(deltaVariant.Text)` on those.

```go
for stream.Next() {
    event := stream.Current()
    switch eventVariant := event.AsAny().(type) {
    case anthropic.ContentBlockDeltaEvent:
        switch deltaVariant := eventVariant.Delta.AsAny().(type) {
        case anthropic.TextDelta:
            fmt.Print(deltaVariant.Text)
        }
    }
}
if err := stream.Err(); err != nil {
    log.Fatal(err)
}
```

The `stream` is the value returned by `client.Messages.NewStreaming`. Each switch has a single case, so events of any other type, and deltas of any other type, match nothing and are skipped by this loop.